**`WebSearch` tool in the TypeScript Agent SDK**

`WebSearch` searches the web and returns formatted results. Its input type, `WebSearchInput`, has one required field, the `query` string. It also has two optional fields, `allowed_domains` and `blocked_domains`, and each of them is an array of strings rather than a single string.

```typescript
type WebSearchInput = {
  query: string;
  allowed_domains?: string[];
  blocked_domains?: string[];
};
```